**Where Claude Code cloud sessions and Code Review connect from**

Claude Code cloud sessions that run in Anthropic-hosted environments reach your repositories from Anthropic-managed infrastructure, and so does Claude Code's Code Review. This matters for any repository host that filters connections by IP address, because the traffic originates on Anthropic's side. For cloud sessions, the statement covers Anthropic-hosted environments; a self-hosted environment has its own network paths to consider.